**Can tool calls share the worker's access on a cloud platform?**

*First time deploying a self-hosted Claude Managed Agents worker through a cloud platform. Is there anything the agent's tools specifically shouldn't be able to touch? And does the answer depend on which cloud?*

Two things should be out of reach: the worker's cloud credentials and the cloud metadata server. Run tool calls in a place where they can access neither. The guidance is the same on every cloud platform for Claude Managed Agents (beta), including Claude Platform on AWS and Claude Models on Google Cloud (Anthropic managed). On these platforms the worker authenticates with the platform's credentials instead of the environment service key. Anthropic's security boundary stops at your sandbox, so setting up this separation falls to you.